One conversation per issue is the practice Anthropic support asks Claude and Console users to follow. A second request about the same problem becomes a duplicate that has to be re-triaged, which usually slows the answer down. A user who has not heard back should reply in the existing conversation, either in the support messenger or by email. Doing so moves it back into the queue with its history intact.